Three weeks into a regulatory affairs job, a new associate opens a draft device protocol and meets a wall of three-letter terms. The draft came from the clinical-trial-protocol skill in Anthropic's anthropics/healthcare repository, whose Step 4 has Claude add an alphabetical abbreviation list as Section 10.14.

The skill's example list spells out these regulatory terms:

- CFR: Code of Federal Regulations
- GCP: Good Clinical Practice
- HIPAA: Health Insurance Portability and Accountability Act
- ICF: Informed Consent Form
- ICH: International Council for Harmonisation
- IDE: Investigational Device Exemption
- IFU: Instructions for Use
- IND: Investigational New Drug
- IRB: Institutional Review Board
- PMA: Premarket Approval

IDE and IND both appear because the skill supports medical devices through the IDE pathway and drugs through the IND pathway. These entries are examples, and the list in the associate's draft is meant to be specific to that protocol.